**`archived_at` and the rest of the session record**

`archived_at` is the nullable timestamp on a Claude Managed Agents session object; like `created_at` and `updated_at`, it is an ISO 8601 string. Identity comes from `type` (always `"session"`), a unique `id` and a human-readable `title`. The object also includes `environment_id`, the `agent` configuration object, a `resources` array listing attached files, repos and memory stores, and `stats`, an object of timing statistics.